**Claude Managed Agents beta availability**

Claude Managed Agents has beta status, and its beta header is `managed-agents-2026-04-01`. Four platforms offer the feature, each of them in beta:

| Platform | Status |
| --- | --- |
| Claude API | beta |
| Claude Platform on AWS | beta |
| Amazon Bedrock | beta |
| Claude Models on Google Cloud (Anthropic managed) | beta |